**When I tell Claude to check an NDA against "our standard," how does it know what our standard is? I don't want some generic checklist.**

It learns that from the working folder. Put your standard mutual NDA template and your NDA playbook together in one folder on your machine, for example `standard-mutual-nda.docx` and `nda-playbook.pdf` in `NDAs/Intake`. Then, in the Claude desktop app, click **+ Add folder** and select it. Claude Cowork reads from that folder, so "our standard" means your own positions on term, law and carve-outs instead of a generic list. The folder works in both directions: Claude also writes the triage card, its result for the NDA, back to the same folder.